Kwame maintains a web shop and has a wish list for a Claude Code plugin: a way to deploy on request, a check that runs by itself, access to his orders database, and per-user preferences. He cannot tell which building block fits which wish.

The plugin-dev command `/plugin-dev:create-plugin` sorts needs into five component types. Skills hold specialized knowledge or user-initiated actions such as deploy, configure and analyze. Agents handle autonomous tasks like validation, generation and analysis. Hooks provide event-driven automation, such as validation or notifications. MCP, the Model Context Protocol, integrates external services such as databases and APIs. Settings carry user configuration in `.local.md` files.

By that mapping, Kwame's deploy action is a skill, his database access is MCP, and his preferences are settings. His automatic check is a hook if an event fires it, or an agent if it is an autonomous task.